**Where does the message loop go in a Python browser agent?**

*I picked a provider's driver. How do I hook it to Claude in Python, and does my `for` loop sit inside or outside the `with`?*

Keep it inside, so that the driver stays open while the tool runner runs the agentic loop. This pattern uses the beta browser toolset in Anthropic's Python SDK with `claude-opus-5-6` on the Claude API:

```python
from anthropic import Anthropic
from example_browser_provider import ExampleBrowser  # made-up provider

client = Anthropic()
with ExampleBrowser() as browser:
    runner = client.beta.messages.tool_runner(
        model="claude-opus-5-6",
        max_tokens=1024,
        tools=[browser],
        messages=[
            {"role": "user", "content": "Open example.com and tell me its heading."}
        ],
    )
    for message in runner:
        print(message)
```

`ExampleBrowser` and `example_browser_provider` are made up. Substitute your provider's driver class and package, and set them up as that provider's docs describe.